# The Zoom Events API reference in the Zoom plugin

Anthropic's knowledge-work-plugins repository on GitHub contains a partner-built Zoom plugin, a Claude plugin for planning, building and debugging Zoom integrations. One of its files, `skills/rest-api/references/events.md`, is an endpoint inventory for the Zoom Events API. It mirrors the official Zoom API Hub OpenAPI document for Events, published at https://developers.zoom.us/api-hub/events/methods/endpoints.json, and its methods and paths are generated from that document's `paths` object.

The base URL is `https://api.zoom.us/v2`. Endpoints for events, files and hubs are found beneath the prefix `/zoom_events`.

The inventory counts 90 endpoint operations across 52 path templates. An operation is one HTTP method on one path, and operations are grouped under 17 tags:

| Operations per tag | Tags |
|---|---|
| 15 | Sessions |
| 9 | Video On-Demand |
| 8 | Ticket Types |
| 7 | Reports |
| 6 | Events, Exhibitors |
| 5 | Event Access, Hubs, Speakers, Tickets |
| 4 | Attendee Actions, Video On-Demand Registrations |
| 3 | Files |
| 2 | Co Editors, Emails, Registrants, Videos |

Two usage notes accompany the inventory. The first concerns scopes: their names are defined for each operation and are frequently granular, so a developer should check the exact scopes on the API Hub operation page before implementing a call. The second divides the work between two places in the plugin. The reference file serves endpoint discovery and inventory, whereas the `../examples/` folder shows orchestration patterns and should not be treated as canonical for path names.